Hannah manages six engineers who recently started getting automated reviews on their pull requests. She wants a short list of habits that will make those reviews more useful over the coming months.

Her team uses the Code Review Plugin from Anthropic's claude-plugins-official repository, which launches several agents to review a pull request and checks changes against CLAUDE.md guideline files. Four tips in its README fit her goal.

The first is to write specific CLAUDE.md files, because clear guidelines give better reviews. The second is to include context in pull requests, which helps the agents understand the intent of a change. Third, the team should iterate on its guidelines by updating CLAUDE.md based on the patterns it sees. Fourth, the review should be set up to run automatically as part of the pull request workflow.